Signups at a meditation app jumped the same week that its designer, Lucía, shipped a new landing page. She would like to credit the redesign in the team's review. A colleague is meanwhile worried about a tiny dip in daily sessions.

The metrics-review skill in Anthropic's product-management plugin (GitHub repository anthropics/knowledge-work-plugins) urges care with attribution, the step of assigning a cause to a change. It warns that "Correlation is not causation" and says that when a metric moves, the review should acknowledge uncertainty about why. Lucía can mention the redesign as a possible explanation without presenting it as proven. The skill's workflow also has Claude ask about known events such as launches, outages, marketing campaigns and seasonality. For the colleague's dip, the skill notes that not all movements matter: small fluctuations are noise, and attention belongs on meaningful changes.